At a university, the IT group caps students at a weekly allowance through its LLM gateway, while faculty have no cap. Tomasz is writing the reply that tells Claude Desktop about each person's allowance, and he wonders whether to pad it with zeros for caps that don't exist.

No padding is needed. In the response to Claude Desktop's `GET /api/oauth/usage` request, `limits` is required and holds one entry for each limit. The `kind` is `session` for a 5-hour limit, `weekly_all` for a weekly limit, or `spend` for a spend limit. Kinds that the gateway doesn't have are left out, so a student's list has a single entry:

```json
"limits": [
  {"kind": "weekly_all", "percent": 18, "resets_at": "2027-01-11T00:00:00Z"}
]
```

A professor has no limit, so the gateway keeps the field and sends an empty list, `"limits": []`.